# Top-level `cache_control` in a Message Batch request

`cache_control` is an optional top-level parameter in the `params` of a request sent to `POST /v1/messages/batches` in the Claude Message Batches API. Its type is `CacheControlEphemeral` or null. When it is set, the API automatically applies a cache_control marker to the last cacheable block in that request.